**Q: Two annoyances with Claude Code: `/doctor` sits there saying nothing for ages, and a broken JSON config gives me no clue where the mistake is. Fixed yet?**

Both were improved in Claude Code 2.1.326. `/doctor` now shares its findings as it works instead of staying silent until the full report is ready. And when a settings file or a `.mcp.json` file contains broken JSON, the error message gives the line and column of the problem, so you can go straight to that spot in the file.